A Python service that turns meeting notes into slide outlines crashes now and then in the middle of reading a stream. Its `try` block surrounds only the code that runs the tool, so the `ValueError` escapes.

The tool sets `eager_input_streaming`, so the Claude API passes its input along unvalidated. When the JSON cannot be parsed at all, the Python Claude SDK raises `ValueError` from the stream iterator. The handler has to wrap the whole `with client.messages.stream(...)` block:

```python
try:
    with client.messages.stream(...) as stream:
        message = stream.get_final_message()
except ValueError:
    ...  # re-issue the request, with a cap on retries
```

The SDK tool runners (beta), which drive the tool loop automatically, surface the same parse error from their iteration, so the loop over the runner gets wrapped. This guard covers only unparseable JSON. Malformed input often parses into a truncated object, so schema validation is still needed.